**How to prompt a coding executor to use the Claude advisor tool**

The advisor tool (beta, type `advisor_20260301`, header `advisor-tool-2026-03-01`, Messages API) lets the working model, called the executor, consult a stronger advisor model. Left without system-prompt steering, executors tend to call it too rarely in some domains, and coding most of all. These steps aim for steady timing and roughly two to three calls per task.

1. **Order the prompt.** Start the executor's system prompt with Anthropic's suggested timing block, and put the block about handling advice immediately after it. Both come ahead of any other sentence that mentions the advisor.

2. **Separate orientation from substantive work.** Finding files and fetching a source are orientation and come first. The timing block then says:

```text
Call advisor BEFORE substantive work — before writing, before committing to an interpretation, before building on an assumption.
```

3. **Keep the other triggers.** The executor should also call when stuck, when weighing a different approach, and when it believes it has finished. A task of more than a few steps gets at least one call before an approach is chosen and one before completion is declared. Short reactive tasks need no repeated calls, since the first brings most of the value.

4. **Save before the closing call.** The executor writes the file, saves the result or commits the change first. Consultation takes time, and a session that ends partway through keeps only what was made durable.

5. **Add a funnel-in sentence.** If the agent has a planner-like tool, such as a todo list, tell the executor to call the advisor before using it, so the plan flows into that tool. The suggested blocks reinforce early calling, but you write this sentence yourself.

Claude Haiku 4.5 executors on mostly coding workloads have an alternative block that replaces both.